**What is Mojo — Pocket Capture? I saw it in the Claude marketplace.**

Mojo — Pocket Capture is a connector listed in the Claude marketplace. Once it is added to Claude, you can talk in plain language to your own leads, your funnel and your capture setup, which is to say the people you have captured as leads, how they move through your pipeline, and the forms and capture points that collect them. Its tagline puts it briefly: "Talk to your leads, funnel, and capture setup." The conversation is about your own Pocket Capture operation, so you can ask Claude about it in ordinary sentences.